Imagine uploading a long report to the Claude Files API and ending up with a file whose entire contents are the characters `upload_me.txt`. That happens when PHP code gives the upload a file name as a plain string, as in `$client->files->upload(file: 'upload_me.txt')`, since the Anthropic PHP SDK takes strings as contents and not as paths. With SDK 0.43.0 or later and no beta header, the fix is to open the file and hand the handle to `FileParam::fromResource()`.

```php
use Anthropic\Core\FileParam;

$file = $client->files->upload(
    file: FileParam::fromResource(fopen('upload_me.txt', 'r'), contentType: 'text/plain'),
);
```